A tabletop-miniatures shop runs a Claude assistant for painting advice. Its developer sends one Admin API request that attaches a bucket to a workspace in two fields, `safeguards_storage` and `transcripts_storage`. The second is refused with a 400 error, and the first turns out not to be attached either, because a failed check changes nothing.

Under Enterprise Frontier Safeguards (beta), there is a fallback while the cause is sorted out. Whichever error refused the bucket in `transcripts_storage`, the same request can be sent with that field removed. If Anthropic accepts it, the workspace ends up with `safeguards_storage` attached and nothing more.

Acceptance isn't guaranteed. The reduced request can come back with `transcripts_storage_required`, and then the options are a bucket that can receive Transcripts and Safety Cases or a message to the Anthropic account team.